**Q: My understanding is that xlsx-author in the Valuation Reviewer plugin can make a spreadsheet even when nobody has Excel open. Is that correct?**

That's correct. The `xlsx-author` skill produces a .xlsx file on disk instead of driving a live Excel workbook. The Claude marketplace listing for Valuation Reviewer describes this mode as headless, meaning the file is written without operating a running spreadsheet application. The skill is intended for managed-agent sessions with no open Office app, where the result is a saved .xlsx file rather than edits to an open workbook. Within the Valuation Reviewer plugin, `xlsx-author` sits alongside three other skills: `ic-memo`, `portfolio-monitoring` and `returns-analysis`.